**Q: People on my team keep saying "first host" and "added host" about our Claude Enterprise MCP tunnel. Aren't the Docker Compose machines all peers?**

Any of them can receive a request, but their certificate roles differ. The first host is the one that was set up first. It ran the setup component, except when you use your own server certificate.

An added host is one that joins afterward. It uses the first host's server certificate and certificate authority (CA), and you get the certificate onto it by copying `data/tls.crt` and `data/tls.key` from the first host. Don't run setup on an added host, and don't schedule renewal there. When setup issued the certificate, the first host alone renews it, and you copy each new certificate to the added hosts.